Last month a mobile game studio restructured how its backend modules fit together, but the written instructions that its developers give Claude Code still describe the old design. The lead programmer wonders who should have fixed them, and when.

Those instructions live in CLAUDE.md, the file that records repository conventions, environment setup and project-specific behaviors for Claude Code. Anthropic's guide "How to scale agentic coding across your engineering organization" advises treating this file like documentation. It names two triggers for an update: an architectural decision changes, or a new pattern emerges.

The guide also says where the update belongs, which is in pull requests alongside the code changes. For the studio, the pull request that restructured the modules would have carried the CLAUDE.md edit too. Handled this way, the file works as living documentation that keeps Claude Code aligned with the team's evolving practices.